**Can a Claude Tag Slack channel run its sessions on our self-hosted runners, or only in a regular environment?**

Either works, and both go in the same field. The `environment_id` setting names the environment that Claude's sessions run in. It takes the identifier of an active environment of your organization, which starts with `env_`, or the identifier of one of your organization's self-hosted runner pools, which starts with `ccpool_`. A runner pool qualifies only if every member of the organization may use it. The value is a string of 1 to 64 characters, and null clears it. You can include it in `settings` when calling the beta Claude API endpoint `POST /v1/organizations/claude_tag/slack_channels`.